Suppose nine companies on a watchlist all report in the same week. Daniel, a graduate student adapting the Research Desk sample from anthropics/cwc-workshops, wonders whether the weekly run would try to rework all nine.

The weekly memo prompt of this Claude Managed Agents workshop, `research-desk/prompts/memo_task.md`, sets a limit. For each watchlist company, the agent checks whether a new filing of type 10-K or 10-Q has appeared since the desk's note on that company. Companies with a new filing get a focused update, but when there are many, the agent is told to "limit yourself to the three most significant."

A focused update has defined contents. The agent refreshes the numbers and the risk changes, and it updates the company's note in the desk's memory. In Daniel's busy week, the check covers the whole watchlist, while the update covers the three most significant filers.